Files from another matter are off limits to Claude unless `Cross-matter context` is `on`. With matter workspaces enabled, outputs go to `~/.claude/plugins/config/claude-for-legal/employment-legal/matters/<matter-slug>/`, and the active matter's `matter.md` supplies context and overrides; when no matter is active, the user is asked to say `practice-level` or run:

```
/employment-legal:matter-workspace switch <slug>
```

In-house users have the `## Matter workspaces` setting in the practice-level CLAUDE.md turned off by default, so practice-level context applies. These rules come from worker-classification, a skill in the employment-legal plugin of Anthropic's claude-for-legal repository.